A quiz-night host wants to stop players from whispering answers to each other during rounds, and sometimes to silence messages altogether. The app's developer asks how the screen should react.

In the Zoom Video SDK for Web, the host can disable chat or limit it to public messages only, so an app should check chat privileges. The React `Chat` example in the partner-built Zoom plugin (anthropics/knowledge-work-plugins repository) handles both settings. Under `ChatPrivilege.NoOne`, it disables the text input, the Send button and the receiver dropdown, and shows "Chat has been disabled by the host". Under `ChatPrivilege.EveryonePublicly`, which allows sending only to everyone, it disables the receiver dropdown.

```typescript
const isDisabled = privilege === ChatPrivilege.NoOne;

// on the receiver <select>
disabled={isDisabled || privilege === ChatPrivilege.EveryonePublicly}

// on the text <input>
disabled={isDisabled}

// on the Send <button>
disabled={isDisabled || !inputValue.trim()}
```

The `privilege` state comes from `chatClient.getPrivilege()` and is updated on `chat-privilege-change`.